CMEK setup on Claude Enterprise includes a delay: a customer-managed encryption key takes effect up to a day after you add it. Plan for that interval, since data written before the key takes effect is encrypted with Anthropic's key. The first day also affects search. Content added on the day you add the key might be absent from search results until that content is next updated.